**Best browser setup for staying signed in to Claude in Excel on the web?**

To keep the Claude for M365 sign-in in Office on the web, meet all of these conditions:

- Use a browser other than Safari, which keeps an embedded site's storage only until it quits.
- Work in a normal window, since closing a private one is likely to remove the sign-in.
- Use a browser profile that keeps site data.
- Make sure that profile allows site data for embedded sites, because browsers treat the add-in's storage as third-party.

Even with this setup, a sign-in with a claude.ai account still expires 27 to 30 days after you signed in, and you then sign in again.